Storms have cancelled all crossings, and a ferry operator wants its rebooking agent to hold off until a new timetable exists. The agent runs on self-hosted Claude Managed Agents with many sessions open. The on-call developer's plan is to interrupt them one by one and block incoming jobs at the proxy.

Pausing the agent does both at once. The capability was added to self-hosted Claude Managed Agents on December 9, 2026: one request interrupts the agent's running sessions and refuses new work until the agent is unpaused. When the timetable is ready, the developer unpauses the agent so that it accepts work again.

A pause isn't a complete stop. Some work can continue during it, so the developer shouldn't treat the pause request as proof that all rebooking activity has ended.